**An empty cost is not a free run**

Missing values default to zero in the page template for a warehouse shift-scheduling assistant on the Claude API, so a variant whose cost couldn't be worked out would look free. On a custom results page for an eval hillclimb (an HTML page beyond `report.html` that lists each variant, or version tried, with its scores, guardrails and cost), a cost that could not be computed is written as "not measured". It is never shown as `$0`. The developer changes the build script so that an uncomputable cost prints those two words, and fills no gap with a guess, since every number on the page is computed from the run files and never typed in.